**One API call, charges from two Claude models**

A single request addressed to `claude-fable-5-2` can produce charges for two models. This happens when Claude Fable 5.2 declines partway through its output and another model, say Claude Opus 4.8, takes over. Normal rates apply to the interrupted part, and Opus 4.8's own rates apply to the rescue. The takeover occurs only for developers who opted in to the Claude API beta known as refusal fallbacks, through the `fallbacks` parameter and its header.